Eight tools make up the tool list of one tax plugin in the Claude marketplace. Two have names that refer to documents: `tax_document_checklist` and `explain_tax_document`. Another two are named for costs and estimates: `compare_filing_costs` and `estimate_taxes`. The remaining four are `ask_tax_question`, `connect_with_expert`, `find_interview_topic` and `tax_deadlines`. All eight belong to TaxAct, a plugin that can be added to Claude from claude.com/marketplace/plugins/taxact.